**Our self-hosted Claude Managed Agents server is upgraded and I'm an admin. What do I click to get my agents' sessions reviewed for risks, and can I skip a couple of agents?**

You want risk detection, and yes, you can exclude agents while enabling it. In the console on your server:

1. Select **Risk detection** and click **Turn on risk detection**.
2. Uncheck any agents that you want to leave out.
3. Click **Turn on for all agents**.

The last click starts the first check immediately, and its calls to your inference provider are billed to you. Confirm beforehand that the server's inference credential can call Claude Haiku 5.5 (`claude-haiku-5-5`), which risk detection requires along with the `admin` role and a release that includes the feature.